**Deploying Claude Code managed settings for Claude for Government**

Managed settings are the administrator-controlled configuration that sends Claude Code users to their agency's Claude for Government sign-in. Claude Code is in early access there. Three guidelines apply to delivering them. Push them through the agency's device management system wherever possible. Use one location on each device. Get them in place before users start Claude Code for the first time, so that the first launch opens the **Cloud gateway** screen, the sign-in screen that connects to the Claude for Government gateway address.